A veteran science teacher with little patience for software jargon asks Claude for tiered versions of a lesson. When they are finished, he wants to hear only what exists, where to find it and how to get it onto paper.

The `k12-lesson-differentiation` skill from the GitHub repository anthropics/k12-teacher-skills gives Claude short instructions for this handover. Claude is to say in plain words what it made and where, and include the links. It tells the teacher that he can print after exporting to PDF. It asks him for any changes he wants to make. The skill's instruction on the technical side is brief: "Don't talk about tools or formats." The message he receives is meant to cover the plan and worksheets themselves, not how they were built.